Agents at a call center use a Claude-powered helper that streams suggested answers while a customer waits on the line. They complain that suggestions take too long to finish appearing. The developer had filed reply length under cost and ranked it low.

Output tokens, the tokens the model generates, affect latency as well as cost. Streamed tokens are latency that the user perceives directly. In a latency-bound product like this one, output-token prompting (prompt changes aimed at reducing generated tokens) moves up the priority list.

The developer should try such edits early and check quality on the app's eval. Two cautions apply. A standing directive rides every request and has to net positive against its own token mass to save money. A brevity cap trades against reply quality, so the median reply-length change should be reported.